To answer a user in Zoom Team Chat, a chatbot must know what the user typed after the slash command, which channel or direct message (DM) should get the reply, and which account is involved. Those values arrive as `cmd`, `toJid` and `accountId` respectively, and the Team Chat webhook guide in the partner-built Zoom plugin (Anthropic's knowledge-work-plugins repository) calls them the key fields. They sit alongside `robotJid`, `userJid`, `userName`, `channelName` and `timestamp` in the payload of the `bot_notification` webhook event.